The Top users table on the Claude for Government Analytics page lists the users with the most tokens in the selected time window. Each user's figures combine their usage across all products. Up to 100 users are listed individually, and beyond that a note says how many more are not listed. If a person moved between organizations, usage from before the move stays with the organization they left.